Mei, a backend developer, sees `Request rejected (429)` in her Claude Code terminal and notices that the number looks like an HTTP status code. She wonders why a coding tool on her own machine reports one, and where the number is defined.

Claude Code gets its model responses by calling the Claude API. As a result, most Claude Code runtime errors, though not all, map to an underlying API error code.

Two references answer two different questions. The Claude Code error reference explains what an error means inside Claude Code and how to recover from it. The Claude Platform error reference holds the raw HTTP status code definitions. Mei reads the first to get her session moving again and opens the second when she wants the definition of the status code itself.